`WorktreeCreate` is a Claude Code hook involved in creating a worktree for a session. In v2.1.203, a failure of this hook outside a git repository stopped blocking the background session from editing files. The change was stated only for directories outside a git repository. Background sessions run without a terminal attached and are managed in agent view, a research-preview feature.